Suppose an agent in a Claude Managed Agents (beta) cloud sandbox builds a report with python-docx and draws its charts with Matplotlib. Launched with `python3.12`, the script would not have those libraries pre-installed, and the same holds for Python 3.10 and 3.13. The common libraries, which also include openpyxl, python-pptx, pypdf, NumPy and pandas, exist only for Python 3.11, so the command to use is the default `python3`.

```bash
python3 build_report.py
```